A bioinformatics instructor is planning two class exercises, one built around bulk RNA sequencing and another around single-cell sequencing, and he would prefer not to set up a separate data tool for each. The Synthesize Bio plugin for Claude covers both. It supports two modalities, or types of data: bulk RNA-seq and single-cell RNA-seq. Synthesize Bio lets Claude generate and analyze gene expression data from a "virtual human," so the instructor describes each experiment in natural language, for instance "tumor vs normal lung tissue", and the platform produces the expression profiles with its Gene Expression Model (GEM). Because the same plugin handles bulk and single-cell RNA-seq, adding Synthesize Bio to Claude once serves both exercises.